# Setting Up OpenTelemetry for the Anthropic TypeScript SDK

OpenTelemetry records work as spans, which are timed units that nest inside one another to form a trace. The Anthropic TypeScript SDK (`@anthropic-ai/sdk`) can emit a span for a call such as `client.messages.create`. A complete setup has three global registrations, and each does a different job.

The **tracer provider** creates and exports spans. It must be registered with `trace.setGlobalTracerProvider` before the first SDK call you want traced. After that, an ordinary `new Anthropic()` client is enough.

The **context manager** lets SDK spans nest under spans your application opens. The class to use is `AsyncLocalStorageContextManager` from `@opentelemetry/context-async-hooks`.

The **propagator** is what the SDK uses to send the `traceparent` and `baggage` headers. `TracerProvider` from `@opentelemetry/sdk-trace` does not register one, so the application supplies it.

```typescript
import Anthropic from "@anthropic-ai/sdk";
import { context, propagation, trace } from "@opentelemetry/api";
import { AsyncLocalStorageContextManager } from "@opentelemetry/context-async-hooks";
import {
  CompositePropagator,
  W3CBaggagePropagator,
  W3CTraceContextPropagator,
} from "@opentelemetry/core";
import {
  ConsoleSpanExporter,
  SimpleSpanProcessor,
  TracerProvider,
} from "@opentelemetry/sdk-trace";

const provider = new TracerProvider({
  spanProcessors: [new SimpleSpanProcessor({ exporter: new ConsoleSpanExporter() })],
});
trace.setGlobalTracerProvider(provider);
context.setGlobalContextManager(new AsyncLocalStorageContextManager());
propagation.setGlobalPropagator(
  new CompositePropagator({
    propagators: [new W3CTraceContextPropagator(), new W3CBaggagePropagator()],
  }),
);

const client = new Anthropic();
const message = await client.messages.create({
  model: "claude-opus-5-6",
  max_tokens: 1024,
  messages: [{ role: "user", content: "Hello, Claude" }],
});
```

In this program the provider holds a `SimpleSpanProcessor` whose `exporter` is a `ConsoleSpanExporter`, so each span is printed to the console. Those two classes and `TracerProvider` all come from `@opentelemetry/sdk-trace`. The `CompositePropagator` combines a trace-context propagator and a baggage propagator, both from `@opentelemetry/core`, while `trace`, `context` and `propagation` come from `@opentelemetry/api`.